**Allowing a whole GitHub Enterprise Server or GitLab host in Claude Code**

Developers on a GitHub Enterprise Server or GitLab host may create their own plugin marketplaces, and an administrator can approve the host instead of each repository. Claude Code does this with a regular expression tested against the hostname of `git`, `url`, and `github` sources, where `github` sources are always treated as `github.com`. An unanchored expression matches any part of a hostname, so wrapping it in `^` and `$` is what restricts it to the whole host. The entry type is `hostPattern`, written in the managed `strictKnownMarketplaces` list as `{ "source": "hostPattern", "hostPattern": "^github\\.example\\.com$" }`.